**Q: If the StockPilot agent sends something past the usual channel, does the message need anything extra?**

One extra line. The notify-templates skill in the StockPilot workshop (anthropics/cwc-workshops) tells Claude: "When you escalate beyond the default channel, add one line saying which threshold was crossed." The default is the `ops` channel, and the thresholds come from the skill's routing table. A message to the purchasing lead about a large order, for example, would state that the single purchase order is over $25k. One sent to Finance might state that the balance of open purchase orders for one supplier would exceed $100k.